An operations engineer at a logistics firm is setting up a background service app that will use Zoom WebSockets. She has the app's ID and secret and wonders whether she also needs something that identifies the company account. The websockets skill in the partner-built Zoom plugin for Claude, in the repository anthropics/knowledge-work-plugins, ties the answer to the authorization mode. In Server-to-Server OAuth mode, abbreviated S2S, the `.env` key `ZOOM_ACCOUNT_ID` is required, because it is used for the account-level token grant for service apps.

She finds the value in Zoom Marketplace, under the credentials of the Server-to-Server OAuth app, and adds it next to `ZOOM_CLIENT_ID` and `ZOOM_CLIENT_SECRET`. The skill lists `ZOOM_ACCOUNT_ID` as required specifically for S2S OAuth mode, whereas the client ID and secret are marked required without that condition.